Four thinking types are reported individually in the Claude Models API's example response for a single model: `enabled`, `disabled`, `adaptive` and `between_tools`. Their `supported` flags sit one level deeper than the overall flag for thinking, inside an object called `types`. The whole structure is `capabilities.thinking`, returned by Get a Model (`GET /v1/models/{model_id}`). The overall flag and the adaptive flag have these paths:

```
capabilities.thinking.supported
capabilities.thinking.types.adaptive.supported
```